Which SPIFFE ID a federation rule must match depends on who asks the SWA Agent for the token. In the file-based setup for Idira Secure Workload Access (SWA), SWA identifies spiffe-helper. When the application obtains its own JWT-SVID (short-lived identity token), the Workload Identity Federation rule needs the workload's ID, which isn't necessarily the same value. That second arrangement drops the spiffe-helper service and substitutes its own steps for the file-based variables, the Claude API call, and the result check. It works by passing the Anthropic SDK a fetching function known as a token provider.